Pulling insights out of observability data used to require specialized query language expertise, according to Anthropic's claude.com article on the benefits of agentic coding. The same analysis can now be requested by asking questions in natural language. The product Anthropic points to as its example is Grafana's Claude-powered intelligent assistant, which it presents as evidence that expert-level tasks become reachable regardless of a person's specialization.